**I'm starting a PhD and will be reading a lot of papers. Which literature sources does Anthropic's Bio-Research plugin connect Claude to?**

Three MCP servers in the Bio-Research plugin share the category placeholder `~~literature`. The one from the U.S. National Library of Medicine searches biomedical literature and research articles. The one from deepsense.ai gives access to preprints from bioRxiv and medRxiv. Consensus supplies AI-powered search and synthesis of peer-reviewed research. A fourth server sits in a separate category: John Wiley & Sons provides access to academic research and publications, and its placeholder is `~~journal access`.